A Claude API conversation has three parts that an app should keep the same from start to finish. The first is every message in the conversation's list, Claude's replies included. The second is the system prompt. The third is any tools, which are functions that Claude can use. Changing one of them means that Claude's saved thinking no longer matches the conversation.